**Q: I've worked with lemlist for a while and mostly care about prospecting. Which tools in its Claude plugin deal with leads?**

Three of the ten tools in the lemlist plugin's Claude marketplace listing relate to leads: `lemleads_search`, `get_lemleads_filters` and `push_leads_to_contacts`. Two of them use the term "lemleads" in their names, and the third names both leads and contacts. Leads also appear in the listing's own text on claude.com. The tagline reads "AI agents find signals, enrich leads, enable outreach", and the description includes searching leads alongside managing lemlist campaigns and analyzing performance, all through natural conversation.